Claude Managed Agents (beta) supplies the harness and infrastructure needed to run Claude as an autonomous agent. It provides a fully managed environment in which Claude can securely read files, run commands, browse the web and run code. Because the product includes these pieces, a developer does not have to build an agent loop, a sandbox, a tool execution layer or a runtime before putting Claude to work on a task.